**A `400` from a malformed Claude Tag reply mode**

Writing a mode's name as a bare string is one way to get a `400` from the beta Claude Tag API for Claude Enterprise organizations. Both of these bodies are refused, on Slack channels and workspaces alike:

```json
{"settings": {"reply_mode": "mention_only"}}
```

```json
{"settings": {"reply_mode": {}}}
```

An unrecognized `type` fails as well. To set how Claude takes part in a channel, wrap a known mode name in an object, so that `reply_mode` is, for example, `{"type": "mention_only"}`.